**`agent.custom_tool_use` event (Claude Managed Agents, beta)**

`agent.custom_tool_use` is the session event that Claude Managed Agents emits when the agent calls a custom tool. It appears among the events returned by `GET /v1/sessions/{session_id}/events`. Besides `type`, the event carries `id`, `input` (the input parameters for the call), `name` (the custom tool being called) and `processed_at` (when the tool use was processed). Three more fields are optional: `evaluated_permission`, `evaluation` and `session_thread_id`.

```json
{
  "type": "agent.custom_tool_use",
  "id": "EVENT_ID",
  "name": "lookup_order",
  "input": {"order": "1042"},
  "processed_at": "2026-01-15T10:00:00Z",
  "evaluated_permission": "allow",
  "evaluation": {"type": "always_allow"}
}
```